# Worked example: turning an investigation memo into an HR summary

Suppose employment counsel has finished an investigation with three allegations, using the internal-investigation skill from the employment-legal plugin in Anthropic's claude-for-legal repository. HR must now decide on disciplinary action, so counsel asks for an HR summary. The skill's instructions to Claude give the document this outline:

```markdown
Confidential — HR Use Only — Do Not Distribute

What happened: [factual summary, no legal analysis]

Finding on each allegation:
  Allegation 1: Sustained
  Allegation 2: Not Sustained
  Allegation 3: Inconclusive

Recommended action: [recommendation]
```

The findings shown are illustrative, and they use the only three labels the skill defines for this purpose. The header is the exact text the skill assigns to HR summaries.

Much of the memo does not carry over. Its factual findings cite entries in the investigation log by bracketed ID, and the HR version drops those IDs along with document citations, which stay in the memo. Credibility methodology is left out as well, as are privilege analysis, legal exposure assessment and attorney mental impressions.

HR should read the recommended action as a recommendation. The skill states that it makes no disciplinary decisions and that it supports the attorney's findings rather than HR's action. The header is likewise no assurance of privilege, which the skill says turns on how the investigation is structured and not on the memo's label.

The facts behind the summary were gathered by people. Someone else interviewed the witnesses, and the skill logged the notes. Any Upjohn warnings came from outside the skill, which only tracks whether they were given. A file in a format the skill could not parse would have been flagged for manual review and left unprocessed.